To get the Zoom Video SDK files onto a Linux machine before compiling a bot that joins sessions, the SDK archive has to be unpacked and its folder entered. The session-join example in the partner-built Zoom plugin, part of Anthropic's knowledge-work-plugins repository, makes this step 1 of its build and uses two commands:

```bash
# 1. Extract SDK
tar -xf zoom-video-sdk-linux_x86_64.tar.xz
cd zoom-video-sdk-linux_x86_64
```

The archive being extracted is `zoom-video-sdk-linux_x86_64.tar.xz`, and the working directory afterwards carries the same name without the `.tar.xz` ending.